**How many different block types can a `BetaBrowserToolUseBlock` be in Claude's beta Messages API?**

Thirty-one. `BetaBrowserToolUseBlock` is a union type whose members are the tool use blocks for browser actions. It begins with `BetaBrowserNavigateToolUseBlock`, `BetaBrowserListTabsToolUseBlock` and `BetaBrowserNewTabToolUseBlock`, followed by 28 more. Among the 31 are the blocks for navigation, for the tab actions `list_tabs`, `new_tab`, `switch_tab` and `close_tab`, and for reading a page or its output with `read_page`, `get_page_text` and `read_console`. The blocks for those named actions carry `type: "tool_use"` and `toolset_name: "browser"`, with the action in `name`.